**Amazon Ads Optimizer – Automations.app: an overview**

Amazon Ads Optimizer – Automations.app is a plugin in the Claude marketplace on claude.com. According to its listing, the plugin bundles 12 Amazon Ads skills, and together they cover Sponsored Products, Sponsored Brands, display, keyword and ASIN targeting, bids, budgets, ACoS, ROAS and reporting. An ASIN is Amazon's identifier for a product. ACoS (advertising cost of sales) and ROAS (return on ad spend) are measures that relate ad spending to sales.

One skill looks at the account as a whole. The listing describes `amazon-ads-account-audit` as working from an export of an Amazon Ads account. It reviews that export to identify measurable opportunities in four areas: campaign types, budgets, targeting and retail readiness.

Two other skills take a narrower view. The first, `amazon-ads-budget-pacing`, deals with how campaigns are spending. It diagnoses Amazon Ads campaign pacing and then proposes changes to how budget is allocated, and those proposals stay within the approved total. The second, `amazon-ads-display-review`, is limited to display advertising. It examines Amazon display campaigns by their goal, their audience and their attribution, and it suggests optimization tests that the listing calls "non-mutating."

As the listing words them, the three skills produce findings or suggestions. The audit identifies opportunities, the pacing skill proposes reallocations inside a total that has already been approved, and the display review suggests tests.